Running your own summarizer means doing in application code what Claude API compaction does on the server. You decide the timing, then write the summarization call, its prompt and the history rewrite, and send the result as a message of your own. No beta header or parameter is involved. It is the right pick when you already run one and it replaces the whole history with the summary.